**MyBills AI: checking Indian household bills in Claude**

MyBills AI is a plugin in the Claude marketplace for checking household bills in India from inside the chat. Its listing carries the title "MyBiils AI", with a double i, while the description spells the name MyBills AI, so both spellings refer to the same plugin. It covers five kinds of bill: electricity, water, piped gas, mobile postpaid and broadband.

A biller is a company that issues such a bill. The marketplace listing states that the plugin's search works across 300+ billers all over India. Once a user has identified a biller and a bill, the plugin fetches that bill from the company and reports three details in the chat: the amount, the due date and the name on the bill.

The plugin also keeps records of two kinds. Bills that a user checks are saved for next time. Separately, every bill that the user has paid stays in a history, and each entry there carries the amount, the date and the time. The details shown for a fetched bill therefore differ from those kept for a paid one: the first set includes a due date and a name, and the second includes a date and time.

Four tools come with MyBills AI, and the listing names them as follows:

- `choose_option`
- `clear_chat`
- `open_agent`
- `send_message`